A developer adds a cheat-detection helper to a game studio's internal tools and wants declined questions passed to another Claude model automatically. She has put `fallbacks="default"` in her call. A teammate's older service sends a header ending in `2026-06-01`, and she is unsure what her own request requires.

The feature is server-side fallback, which retries a refused request on another model within the same Messages API call. It is in beta, so each request needs a beta header. Two values are accepted: `server-side-fallback-2026-07-01` and `server-side-fallback-2026-06-01`. In the Python SDK, the value goes in `betas` on `client.beta.messages.create`:

```python
client = anthropic.Anthropic()

response = client.beta.messages.create(
    model="claude-opus-5-6",
    max_tokens=1024,
    fallbacks="default",
    messages=[{"role": "user", "content": "How do speed hacks show up in logs?"}],
    betas=["server-side-fallback-2026-07-01"],
)
print(response.model)
```

Here `"default"` selects the model that Anthropic recommends for the refusal's category. A category with no recommended model stays refused.